The macOS modifier keys used in Claude Desktop's Code tab shortcuts map to Windows and Linux keys by three rules. Cmd+Option becomes Alt, Cmd+Ctrl becomes Ctrl+Alt, and Cmd becomes Ctrl. A shortcut that starts with Ctrl needs no conversion and stays the same on every platform. Under these rules, Cmd+N (new session) turns into Ctrl+N, Cmd+Ctrl+W turns into Ctrl+Alt+W, and Ctrl+O (cycle view modes) is left unchanged.